# Lecture notes: two paths for an MCP credential on Claude Platform on AWS

Claude Platform on AWS offers the MCP connector, which links Claude to remote Model Context Protocol servers, through two APIs. The Messages API and Claude Managed Agents both carry it in beta for all models. They differ in where the server details and the secret travel.

**Path 1: inside each request.** With the Messages API, the configuration is repeated on every call. The request lists the server in `mcp_servers` and pairs it with an `mcp_toolset` in `tools`. When the server uses OAuth, the developer's code acquires the access token, refreshes it, and places it in `authorization_token`:

```json
{
  "type": "url",
  "url": "https://mcp.example.com/sse",
  "name": "example-mcp",
  "authorization_token": "YOUR_TOKEN"
}
```

On AWS such a request sends the beta header `mcp-client-2026-11-21` or `mcp-client-2025-11-20`. The value `mcp-client-2026-09-15` is not listed for this platform.

**Path 2: through a vault.** Managed Agents divides the information between two objects. The agent declares which MCP servers it uses. Each session then references a vault, which supplies the credentials. As a result, the agent definition contains no secrets.

| Question | Messages API | Managed Agents |
| --- | --- | --- |
| Where are servers named? | In every request | On the agent |
| How do credentials arrive? | `authorization_token` | A vault that the session references |

**Status and data handling.** The connector is in beta on every model, whichever API is chosen. It is not eligible for zero data retention (ZDR) or HIPAA. These terms apply to `/v1/messages` requests that include `mcp_servers`, and their data is retained according to standard policy.